# Two tokens, one call: the runtime path from an Azure VM to Claude

Calling the Claude API from Azure through Workload Identity Federation (WIF) involves two credentials. The first is a JSON Web Token (JWT) signed off by Microsoft Entra ID as proof of the workload's identity. The second is a short-lived Anthropic access token of the form `sk-ant-oat01-...`, and this is the one that accompanies requests to Claude.

Consider a nightly job on a VM with a managed identity. It asks the Azure Instance Metadata Service (IMDS) for the first token at `http://169.254.169.254/metadata/identity/oauth2/token`, passing `api-version=2018-02-01` and the header `Metadata: true`. That address serves VMs and VM Scale Sets; App Service, Functions and Container Apps cannot reach it and have their own endpoint.

The payload of a v2.0 token answers several questions. `iss` names the issuer as `https://login.microsoftonline.com/<TENANT_ID>/v2.0`, and `tid` repeats the tenant ID. `sub` and `oid` give the identity's object ID, while `azp` gives its client ID. `aud` is the `<APP_ID>` of the audience registration, `ver` reads `"2.0"`, and `exp` marks expiry. Decoding one sample shows what Anthropic will be asked to match. If `ver` turns out to be `1.0`, the names and values are different.

The job then presents the JWT at `POST /v1/oauth/token` and receives the second token.

This exchange is the last of four setup steps common to all Azure platforms. Before it, one app registration is created as the Claude API audience, the platform identity is set up, and Anthropic is configured with the tenant's Entra issuer, a service account and a federation rule that matches the token's claims.